**Troubleshooting: A Claude Chatbot That Loses the Thread, Lags or Answers Off Target**

These three complaints about a chatbot built on the Claude API point to three different concepts.

**Symptom: the bot becomes incoherent late in a long conversation, or struggles with a very long prompt.**
Consider the context window, the amount of text a language model can refer back to as it writes. It serves as working memory and is not the same thing as the training corpus. A smaller window might limit a model's ability to handle long prompts or remain coherent through an extended exchange. A larger one lets the model process and respond to lengthier, more complex input.

**Symptom: users wait too long for replies.**
The quantity at issue is latency, the delay from submitting a prompt to receiving the generated output. Lower latency means faster responses, which is crucial for chatbots, real-time applications and interactive experiences. Work through the factors that can affect it:

- the size of the model
- the capabilities of the hardware
- network conditions
- the complexity of the prompt
- the complexity of the generated response

**Symptom: the bot uses a document store, yet its answers miss the point.**
In retrieval augmented generation (RAG), material from an external knowledge base is fetched at query time and passed to the model with the question. The technique's effectiveness depends on two things, so check both. First, inspect whether the knowledge base holds good, relevant content. Second, look at what was actually retrieved for the failing query, since the quality and relevance of that retrieved material matter too.